Enhancing the workflows a user already has, and opening up new ones, is the stated reason to connect Claude with Pi Security, a plugin described as an agentic product security platform. Its Claude marketplace listing credits these benefits to a context engine, which the listing calls "industry-leading." Both the promised benefits and that label are claims made by Pi Security's listing.